A team behind a recipe-planning app defines its Claude Managed Agents setup in Terraform. Every merge to the main branch should apply the changes, but so far an engineer has pasted a long-lived secret into the CI settings so that the job can reach the Claude API.

The official Anthropic Terraform provider, `anthropics/anthropic` (in beta), has a recommended credential for pipelines on the Claude API: a Workload Identity Federation profile. With federation, the job presents an identity token and receives an access token. The job selects the profile through the `ANTHROPIC_PROFILE` environment variable:

```bash
export ANTHROPIC_PROFILE=ci
terraform apply
```

Here `ci` stands for the name of the team's federation profile. The pasted API key should be removed from the job, since an exported `ANTHROPIC_API_KEY` silently overrides the profile unless the provider block sets `profile`.